`example_policy`, the sample `url_policy` for the Anthropic Python SDK's browser toolset (`browser_toolset_20260801`), judges the address that the browser will actually open, since the model's string arrives unprocessed. It prepends `https://` when the URL has no scheme, turns backslashes into slashes before calling `urlsplit`, and lowercases the hostname. When `urlsplit` hits a parse error it raises, and that exception refuses the `navigate` call too. These lines come from a sample that is not meant as a production policy.

```py
import re
from urllib.parse import urlsplit

# inside policy(_context, url)
with_scheme = url if re.match(r"[a-z][a-z0-9+.-]*:", url, re.I) else f"https://{url}"
parts = urlsplit(with_scheme.replace("\\", "/"))
host = (parts.hostname or "").lower()
```